To tell whether the deletion of a Claude Console organization went through, the Console Admin can look at the upper right corner of the screen after finishing the confirmation steps. A completed deletion produces a short confirmation in that spot. The text of that confirmation reads "Organization deleted", and it is the last step in the self-service deletion flow.